Renaming a Claude API telemetry destination (an OTLP/HTTP target for OpenTelemetry spans) doesn't require resending its other settings, because omitted fields keep what is stored:

```json
{"display_name": "Production collector"}
```

The exception is the registered headers, which disappear if the endpoint's hostname or port changes. At least one of `display_name`, `endpoint_url`, `headers`, `state`, `traces` or `workspaces` has to be sent. These rules apply to the beta endpoint `POST /v1/organizations/telemetry_destinations/{destination_id}`, Update a Telemetry Destination.